Every new hire on a data team gets a wiki page listing the host name, port and key file for the shared build server, to type in by hand for Claude Desktop. The team's administrator would prefer to define the connection centrally.

The Beta key `sshConfigs` defines SSH connections. It was documented in Claude Desktop v4.23118.0 (2026-11-05), and earlier versions already read it. In JSON it is `codeSurface.sshConfigs`, an array of objects:

```json
{
  "codeSurface": {
    "sshConfigs": [
      {
        "id": "build",
        "name": "Build server",
        "sshHost": "build.example.com",
        "sshPort": 22,
        "sshIdentityFile": "~/.ssh/id_build"
      }
    ]
  }
}
```

`id`, `name`, `sshHost` and `sshIdentityFile` are strings, while `sshPort` is an integer and takes no quotes. A second server is another object in the same array. For plist or registry deployment, the MDM key name is `sshConfigs`.